**Q: My read is that Stairwell's biggest challenge was making sense of threat data, more than getting hold of it. Do I have that right?**

Yes. Ben Smith, VP of Engineering at the cybersecurity company Stairwell, said: "Our number one problem is simplifying and summarizing complex data." Anthropic's case study on Stairwell frames the wider problem the same way. Security teams can collect vast amounts of data about potential threats, but they struggle to quickly identify the most critical issues and act on them. Summarization is the job Stairwell gives Claude: it uses the model to analyze and summarize complex security data and to turn technical findings into clear, actionable insights for teams of all experience levels.